**How close does a line have to be to pass nav-tieout, and does Claude just say "mismatch" when it isn't?**

The tolerance is `0.01`. Anthropic's nav-tieout skill, in the statement-auditor plugin of the financial-services repository, has Claude compare every line on the limited partner's statement with the value recomputed from the fund's NAV (net asset value) pack. A bare "mismatch" is not enough: for each difference, the skill tells Claude to note which input drives it. The skill illustrates this with a sample note: "allocated P&L differs — statement used 12.40% ownership, NAV pack shows 12.38% after the Q1 transfer". In that illustration the failing line is allocated profit and loss, and the cause is an ownership percentage that differs from the one the NAV pack shows after a transfer.